"Which step does what?" asks a new hire at a meditation app, looking at an agent meant to fix broken audio links in the content repository and submit the fix for review. The system prompt needs the steps spelled out in order.

For a Claude Managed Agents agent, getting from a fix to a pull request takes three steps, each through a different piece:

1. Edit the files inside the `github_repository` mount, where the repo appears in the sandbox's filesystem.
2. Push the branch with `bash`, one of the tools in the prebuilt `agent_toolset_20260401`.
3. Open the pull request with `create_pull_request`, a tool from the GitHub MCP server.

The last step cannot be handled by the mount, because the mount gives filesystem access only. The agent config therefore has to declare the GitHub MCP server as well, or the sequence ends at a pushed branch.